**Rust project. How do I modify a tool's result, say to add a cache marker, before the tool runner sends it to Claude?**

Anthropic's Rust SDK has no tool runner, so there is no runner step to hook into. The tool runner, a beta helper that runs tools, handles the request and response cycle and manages conversation state, is available in the Python, TypeScript, C#, Go, Java, PHP and Ruby SDKs. In Rust you use the manual tool-use loop: your code handles Claude's tool calls, the tool results and the conversation itself. Any change to a result, including adding `cache_control` for prompt caching, happens in that loop as you prepare the result to send back.